**From a deployed gateway to a working developer machine**

Getting from a running gateway to developers using Claude Code through it starts with confirming that the gateway routes your models. Credentials for each developer come next, followed by a test of Claude Code itself against the gateway. Only after that test are the base URL and credentials distributed, and a verification from a developer machine finishes the job. A checkpoint accompanies every stage. This sequence is the five-step LLM gateway rollout for Claude Code.